**`allow_any_value` on a project tag key: what do true and false mean, and how do they show up in claude.ai?**

The field controls which values a claude.ai project can take under that tag key, the reporting category in the Claude Enterprise project tags beta. When it is `false`, the key accepts only the values on its own list, and claude.ai labels the setting **Predefined values only**. A `cost_code` key set this way needs `CC-4410` on its list before a project can use that code. When it is `true`, labeled **Any value** in claude.ai, the key accepts any valid value, with one exception: archived values are excluded. Read the field from the List Project Tag Keys response in the Admin API.